The seat type selector appears while an admin is adding a member to a Claude Team or Enterprise organization. Its list is limited to seat types that the plan already owns, so a type the organization does not hold will not show up as a choice. If the admin picks a type whose seats are all assigned to other people, Claude prompts the admin to purchase one.